`mcp_servers` and `mcp_toolset` work together to set a permission policy for an MCP server in Claude Managed Agents (beta). The `mcp_servers` array lists the server, and an `mcp_toolset` entry in `tools` carries the policy. These Python arguments to `client.beta.agents.create()` show both:

```python
mcp_servers=[
    {"type": "url", "name": "github", "url": "https://mcp.example.com/github"},
],
tools=[
    {
        "type": "mcp_toolset",
        "mcp_server_name": "github",
        "default_config": {"permission_policy": {"type": "always_allow"}},
    },
],
```

`mcp_server_name` must match the server's `name`, which is `github` here. Reserve `always_allow`, which runs calls without a check, for servers that you trust.